An organization's total may be dominated by one heavy batch pipeline while the project under review is a short interactive chat service. Tuning that chat service to the organization's blended numbers would aim at the wrong tokens, since effort belongs with the audited scope's own spend. The savings available to it depend on its workload shape, for instance how much input is uncached and how input compares with output. Establishing that shape, by measurement or by estimate, is the profiling step of Claude API cost optimization.